**I've done `private_key_jwt` before, so I was going to have my back end sign its own JWT for Claude Platform OAuth. Same deal here?**

Not quite. In the Claude Platform OAuth beta, `auth.claude.com` uses a variation of the `private_key_jwt` method from RFC 7523, and the difference is who signs. The client assertion, the JWT that proves your app's identity, is issued and signed by your identity provider. Your app obtains it and sends it along, but doesn't create it.

That is why the assertion's `iss` claim is your identity provider's issuer. When the request arrives, `auth.claude.com` verifies the JWT against the keys registered for that issuer and against your OAuth app's settings.